A chief technology officer has five minutes at a board meeting to explain why the company should keep investing in coding agents. Her deck holds a dozen charts, and she needs to choose the one point that directors without a technical background will grasp.

Anthropic's guide "Scaling agentic coding across your organization" ends its chapter on measuring return on investment (ROI) with a suggestion for this case. After listing measures such as sprint throughput and Claude Code's built-in Activity Metrics, it concludes that the most compelling metric might be the simplest one. It illustrates the idea with an example statement: "This task used to take our team a week. Now one engineer completes it in half a day." The officer can build a sentence of the same shape from her own records, naming a real task with its old and new durations.